The post-compaction boundary is the first request after compaction has summarized a conversation, and it was a cheaper place for edits that break the prompt cache in an Anthropic test. On August 24, 2026, a triage agent on Claude Sonnet 5 with the 5-minute cache started at low effort, then switched to the default effort and gained one tool. Made together at the boundary after the first compaction, the edits gave sessions of $0.75 USD. Made mid-session at requests 12 and 17, they gave $0.95 USD. The $0.20 USD difference had a 95% confidence interval of $0.11 USD to $0.29 USD.